**Q: Quick sanity check. I grepped 30 Claude API transcripts for a narration phrase my prompt requires and got exactly 30 hits. Full compliance?**

Possibly zero compliance. If each transcript includes the prompt, and the prompt quotes that phrase once, then all 30 hits are your own text. When you count how often the model engages with an instruction, subtract the prompt's own occurrences of each marker; without that correction, static text masquerades as engagement. In your example, 30 raw hits minus 30 prompt copies leaves nothing produced by the model. Only the corrected number tells you whether the instruction is being acted on, and a corrected count near zero means it is being ignored.